A new Claude Code session in the terminal or in VS Code proceeds without routine approval prompts because it starts in auto mode, where a classifier checks actions like network requests and shell commands. Manual mode behaves differently: Claude asks first for most file edits, commands and network access. The rules that decide what Claude may do unasked are its permissions, which can be changed for each project in settings or through `/permissions`.